Before proposing a new discussion group to the Model Context Protocol (MCP) community, a person needs answers to a few questions. Who will facilitate it? Which existing Interest Groups might it overlap with, and what sets it apart from the related ones? What topic will be discussed first? Naming one or more maintainers is possible but optional. Together these items make up the creation template for MCP Interest Groups in SEP-1302, the governance proposal created 2025-08-05.